It is the last day of a sprint at a game studio, commits are pouring in, and the QA lead asks in the incident channel whether the long merge wait is an outage.

The merge wave check in the On-Call Kit's fictional example merge-queue reference (Anthropic's anthropics/oncall-kit repository) answers with two observations. If commits per hour are high and the latest trunk build has finished green, this is a wave, not an incident. The reference's instruction is to "say so and stop."

The word "finished" matters. If that trunk build is still running, the answer isn't known yet, because "absence of failures on an unfinished build proves nothing." In that case the honest reply to the QA lead is that it's too early to tell, and the wave verdict has to wait until the build completes green.